**Q: Our SSH hosts have never had Claude Code managed settings. I figure I can create them with only `cleanupPeriodDays` at 36500 and nothing else changes. Right?**

That key alone isn't enough. Claude Desktop on third-party (3P) supplies a managed policy to Claude Code, and new Claude Code managed settings can replace that policy, including the sandbox.

When you create Claude Code managed settings on a device, SSH host, or WSL distribution that has none yet, also set `parentSettingsBehavior` to `"merge"` in the settings that you create. With that value, Claude Code still applies the managed policy that Claude Desktop supplies. Deploy the two changes together, so that `cleanupPeriodDays` set to `36500` and `parentSettingsBehavior` set to `"merge"` arrive at the same time.